**Q: Can our error-rate alerts on the ZDR workspace double as a check that each marked customer still has zero data retention?**

They can't. Anthropic can decline or withdraw zero data retention (ZDR) for a customer you marked as eligible, and your ZDR workspace might go on answering that customer's requests with no error. A flat error graph tells you nothing here.

Poll the customer's status on a schedule instead. ZDR shares its mark with Enterprise Frontier Safeguards (EFS), so the field on the user profile is `programs.efs.status`, or `Programs.Efs.Status` in the C# and Go SDKs.

Polling has a gap too, since the status doesn't show every refusal. Whenever Anthropic tells you to stop ZDR for a customer, do it regardless of what the field says.